**Q: One of our PMs sent over a whole PRD. I figured I'd just run it through `/product-legal:is-this-a-problem` for a quick read. That's what it's for, isn't it?**

No. In the product-legal plugin of Anthropic's claude-for-legal repository, a request to review a PRD (product requirements document) belongs to launch-review, not triage. The is-this-a-problem skill is built for the quick Slack question that needs a fine, needs a look, or hold call within a minute.

The skill also excludes questions that are actually complex, meaning they raise multiple issues or touch a novel area. It routes those to launch-review or feature-risk-assessment. So a PRD goes to launch-review specifically, and a complex question goes to either of those two.